Mei-Ling, a freelance consultant, is writing an onboarding note for a client whose staff will work with Salesforce from a Claude chat. She wants the note to include the exact names of the tools that come with the connection, spelled correctly, so the client's developers can recognize them.

The Claude marketplace listing for the Salesforce Headless 360 MCP Server, a Beta Service, names four tools:

```
describe
discover
dispatch
dispatch_readonly
```

All four names are lowercase. Two of them are easy to confuse, because `dispatch` and `dispatch_readonly` share a first word but are listed as separate tools. Mei-Ling can copy the list into her note as it stands. The listing gives the names without explaining each tool, and it directs readers who want to learn more about the server to https://developer.salesforce.com/docs/platform/hosted-mcp-servers/guide/headless-360-mcp.html.